For a workload that needs 1M tokens of context and as many as 128K tokens of output, any of the three Active models in the Claude Opus 5 series meets both limits. The Claude API refers to them by alias, the recommended model ID. Claude Opus 5 has the alias `claude-opus-5`, Claude Opus 5.5 has `claude-opus-5-5`, and Claude Opus 5.6 has `claude-opus-5-6`.